**Q: A friend told me Anthropic gave subscribers some credit when cloud sessions in Claude Code went generally available, and that it doesn't eat into normal usage limits. Is that right, and how much was it?**

Your friend has it right. When Claude Code cloud sessions (formerly Claude Code on the web) became generally available, Anthropic offered existing Pro and Max subscribers a one-time credit for cloud sessions. The amount was $100 on Pro and $250 on Max, and the credit is separate from usage limits. It is not a recurring allowance, it was offered to existing subscribers on those two plans, and Anthropic states that terms apply.